**Q: Can Claude Code check its own UI work against my design image? I work in the terminal, if that matters.**

It can, and working in the terminal does matter. Paste, drag, or @-mention your design image, then send:

```
implement this design, then take a screenshot of the result, compare it to the original, and fix any differences
```

This prompt needs a way for Claude to render the result and take a screenshot of it. The Desktop app has that built in. In the terminal you have to add it, by installing either the Chrome extension or a Playwright MCP (Model Context Protocol) server. Set up one of those two before you send the prompt from a terminal session of Claude Code.